`.agent(...)` is where a Claude Managed Agents (beta) session names its agent in the Anthropic Java SDK. The agent can be supplied in two ways: as an ID, or as a typed object built with `BetaManagedAgentsAgentParams`, imported from `com.anthropic.models.beta.sessions`. In both cases the agent must exist before the session is created.

```java
// as an ID
.agent(agent.id())

// as a typed object
BetaManagedAgentsAgentParams.builder()...build()
```